**WisdomAI: Access, Definitions and the Harness**

WisdomAI is a plugin in the Claude marketplace, listed under the tagline "Trustworthy answers from your governed enterprise data." Its listing calls it the enterprise data harness inside Claude and says it is meant for complex analytical questions where the answer has to be deterministic, traceable and consistent.

The word "harness" is best understood through the three roles that the listing separates. Connectors provide access to data. Catalogs and semantic layers provide definitions. The WisdomAI harness applies both of these at runtime, that is, at the moment a question is being answered.

The listing names five things that the harness does at runtime:

1. It selects the right context for each question.
2. It enforces row- and column-level security for the person asking.
3. It optimizes execution for the underlying platform.
4. It verifies results.
5. It repairs failed queries.

Two of these depend on the individual request. Context is chosen per question, and security is enforced for the particular person who asked. A third depends on where the query runs, since execution is optimized for the data platform underneath. The remaining two concern the outcome of a query: results are checked, and a query that fails is repaired.

The listing also makes a claim about the answers that come out of this process. It says every WisdomAI answer is grounded in three things, namely governed definitions, enterprise data and visible sources, and that this grounding makes an answer "trustworthy enough to run your business on."